**Stopping installs and URLs from being redirected in Claude Code**

Once you mention an internal package registry or mirror in the conversation, or list one in your environment, an install that bypasses it for a public registry is blocked by default in auto mode. Editing a registry mirror, webhook receiver, proxy endpoint, or API base URL so that it targets a third-party host unsuited to the task is blocked too, and an example file such as `.env.example` is no exception. The auto mode classifier, the model Claude Code uses to review actions instead of asking you, enforces both rules.